**Surely Asana's Chief Product Officer can change how any of the company's agents behave?**

Not by his own account. Arnab Bose told Anthropic, for its September 2026 article on Asana, that the split between using and training an AI teammate (Asana's term for its agents) is intentional. Asana's communications team owns the company's voice and tone, so it would be the editors and admins of an agent that writes. Bose can draft with that agent but cannot modify its behavior. He added that not everyone needs to understand concepts like skills, behavior, and memory: "There are one or two people on the team who become experts, they set it up correctly, and all the other human beings on the team get the same benefits going forward."